Scope inspection for an existing Claude Compliance API key draws on three signals. The key prefix gives the type: `sk-ant-admin01-` for a Console Admin API key, `sk-ant-api01-` for an Enterprise Admin API key such as a Compliance Access Key. The settings UI lists a Compliance Access Key's scopes in the **Scopes** column of the **Keys** section at `claude.ai/admin-settings/api-access`. A 403 `Missing required scopes` error prints the scopes that the key carries. Console Admin API keys have no selectable scopes.